**Q: My company is moving to Claude Platform on AWS. I figured I'd keep authenticating the way I do with my Claude Console account. Correct?**

No. When your code calls Claude on a cloud platform, it uses that platform's credentials. CLI sign-in, Workload Identity Federation, App Attest, and Developer API keys are the methods for accounts and organizations in the Claude Console (`platform.claude.com`).

The platform-credentials rule applies to each of these:

- Claude Platform on AWS
- Claude Models on Google Cloud
- Claude in Microsoft Foundry
- Claude in Amazon Bedrock (`bedrock-mantle`), for the Messages API at `/anthropic/v1/messages`
- Claude on Amazon Bedrock (`bedrock-runtime`), for the `InvokeModel` and `Converse` APIs and SDK clients such as `AnthropicBedrock`